**`BetaContextManagementConfig` and `add_edit()` in the Claude API Rust SDK**

`BetaContextManagementConfig` holds the context management settings of a beta message request, and `add_edit()` puts an edit into it. Compaction, a beta feature, is expressed as such an edit, `BetaCompact20260112Edit`.

```rust
use anthropic::types::beta::messages::{
    BetaCompact20260112Edit, BetaContextManagementConfig, BetaMessageParam, MessageCreateParams,
};

let mut params = MessageCreateParams::new("claude-opus-5-6", [BetaMessageParam::user("Hello")], 16000)
    .add_beta("compact-2026-01-12")
    .context_management(BetaContextManagementConfig::new().add_edit(BetaCompact20260112Edit::new()));
```

All four types share one module. `MessageCreateParams` has no `Beta` prefix, yet it must be the beta version and not the one in `types::messages`.